Keep or revoke? After a Claude Enterprise MCP tunnel domain or ID fix, your install's certificate authority (CA) on the wrong tunnel can go either way. Revocation, done by an Owner on the wrong tunnel's page, is the outcome when none of that tunnel's other installs shares the CA. Keeping it is the outcome when even one does, because that install would begin failing requests the moment the CA was revoked. The evidence for the choice is the CA fingerprint that each install prints, compared with the one from your install.